**`analyzeSentiment(text)` in the Zoom plugin's RTMS sentiment example**

`analyzeSentiment(text)` is the helper in the Zoom plugin's RTMS sentiment example that classifies transcript text. It sends a POST request to `https://api.openai.com/v1/chat/completions`, authenticating with `OPENAI_API_KEY` as a Bearer token, and asks the model `gpt-3.5-turbo` to label the text positive, neutral or negative. It returns `data.choices[0].message.content`. A comment in the function says any sentiment API (OpenAI, HuggingFace, etc.) can be used.

```javascript
async function analyzeSentiment(text) {
  // Use any sentiment API (OpenAI, HuggingFace, etc.)
  const response = await fetch('https://api.openai.com/v1/chat/completions', {
    method: 'POST',
    headers: {
      'Authorization': `Bearer ${process.env.OPENAI_API_KEY}`,
      'Content-Type': 'application/json'
    },
    body: JSON.stringify({
      model: 'gpt-3.5-turbo',
      messages: [{
        role: 'user',
        content: `Analyze sentiment (positive/neutral/negative): "${text}"`
      }]
    })
  });

  const data = await response.json();
  return data.choices[0].message.content;
}
```